**Worked example: the life of a Zoom Rooms tag**

Suppose an administrator wants to label rooms with a tag through the Zoom Rooms API, and later retire that tag. The endpoints come from `rooms.md`, the reference in the Zoom plugin's rest-api skill in anthropics/knowledge-work-plugins, and they extend the base URL `https://api.zoom.us/v2`. Names in parentheses are operation IDs.

The administrator first checks which tags already exist with `GET /rooms/tags` (`listZoomRoomTags`), which lists all Zoom Room tags. Finding nothing suitable, they create a new one with `POST /rooms/tags` (`createZoomRoomTag`).

Applying the tag can happen in two ways. For one specific room, the call is `PATCH /rooms/{roomId}/tags` (`AssignTagsToAZoomRoom`). To assign tags to Zoom Rooms by location ID instead, the call is `PATCH /rooms/locations/{locationId}/tags` (`AssignTagsToZoomRoomsByLocationID`).

Some time later the tag needs editing, which is done with `PATCH /rooms/tags/{tagId}` (`editZoomRoomTag`). One room turns out not to need it, so the administrator sends `DELETE /rooms/{roomId}/tags` (`unassignZoomRoomTag`) to un-assign tags from that room. When the tag itself is no longer wanted, `DELETE /rooms/tags/{tagId}` (`deleteZoomRoomTag`) deletes it.

```
GET    /rooms/tags
POST   /rooms/tags
PATCH  /rooms/{roomId}/tags
PATCH  /rooms/locations/{locationId}/tags
PATCH  /rooms/tags/{tagId}
DELETE /rooms/{roomId}/tags
DELETE /rooms/tags/{tagId}
```

The two `DELETE` calls have different targets. The one keyed by `{roomId}` un-assigns tags from a room, while the one keyed by `{tagId}` deletes the tag. The required scopes for each call should be checked on its Zoom API Hub operation page.